**Running a Botify tool on many URLs**

When a user asks Claude to run a Botify tool on many URLs, the lists of URLs or rows involved can be kept out of the conversation entirely. The method is to fan the tool out with `batch_run`. Guidance for doing this, and for calling Botify MCP tools correctly whenever the user is on Botify MCP (the link between AI assistants and Botify), comes from a skill in the Botify plugin for Claude. That skill is named `botify-mcp`.